A booking site run by Noor's team moves customers through several pages, then bounces through a second hostname before showing a receipt. She wants to know which of these moves will survive when the site is displayed inside Claude.

For a website embedded in an MCP App, meaning a site loaded in an `<iframe>` inside the app's view, ordinary page changes work. The site can navigate its own frame and submit forms to its own origin. It can't navigate the Claude page around it.

Redirects carry an extra condition. When a redirect happens in the frame, the destination and each origin the redirect passes through must be origins that Claude allows. If `https://book.example.com` redirects through `https://auth.example.com` to `https://receipts.example.com`, Claude has to allow the intermediate origin and the final one. Noor declares every origin she embeds in `frameDomains`.